**Invoke permissions for the Bedrock signing identity**

`bedrock:InvokeModel` and its streaming counterpart, `bedrock:InvokeModelWithResponseStream`, must both be granted to the AWS identity that signs calls for a self-hosted Claude Managed Agents server running with `inference.provider: bedrock`. Grant them on the models you use and on the inference profiles you use. Separately from these permissions, each of those models has to be enabled in the AWS account.